**I'm browsing the anthropics/oncall-kit repo on GitHub and found `test-fixtures/corpus/threads/INC-2017.md`. Is that a real outage write-up?**

No, it's invented test data. The heading reads "INC-2017 — 2026-06-04 (FICTIONAL — test fixture)", and the file is one of the test fixtures kept under `test-fixtures/corpus/threads/`. It is written as an incident chat log. First, alerts-bot reports `mq-depth` firing at 13:31. A responder named Mel Ortiz then guesses that upstream CI is slow, rules that out because pipeline durations are normal, and investigates with the `mq.depth` panel, the coordinator logs and the releases feed. Ortiz names the root cause as "depth growth from mass-retry storm after infra blip", fixes it by pausing retries and draining, and resolves the incident at +38m once metrics return to baseline.